**Why one tool call is often not enough on the Claude API**

Suppose a scheduling assistant built on `claude-opus-5-6` has a `create_calendar_event` tool. To finish a job, the model might book one event, look at the returned confirmation, and only then ask to book another. Code that sends one request, runs one tool, and expects a final answer next does not handle that sequence, since the second response can be another tool request. Multi-step work like this is common in real tasks, and the fix is an agentic loop: a `while` loop that executes requested tools and feeds results back until `stop_reason` is no longer `"tool_use"`.